**Does the plan decide whether API access can sit alongside it?**

A lecturer runs an evening coding club. Tomás is on Claude's free plan, Ingrid pays for Pro, one member has Max, and two others sign in through their employers' Team and Enterprise plans. Next week everyone will try calling Claude from code, and Tomás worries that only the paying members can add a developer login under their usual email.

All of them can. A Claude account is on one of five plans: free, Pro, Max, Team, or Enterprise. An account on any of the five can coexist with a Claude Console account, the account used to access the Claude API, under the same email address.

Nobody in the club has to change plans or invent a new address to hold both. Each member's Claude account and Console account will run independently of one another.